**Q: MCP Registry aggregator, two versions of one server. Which is newer?**

The MCP Registry (in preview, so breaking changes may occur) gives aggregators of its listings four comparison rules at SHOULD level, listed in this order:

1. A version marked "latest" is treated as later.
2. When both are valid semantic versions, semantic versioning comparison rules decide.
3. When neither is a valid semantic version, their published timestamps are compared.
4. When exactly one is a valid semantic version, that one is treated as later.

The version here is the string that every MCP server must define in `server.json`. Rules 2 through 4 depend on whether each string parses as a semantic version, so try that parse on both values.